`client.organization.plugins.installation_settings.list` in the Python SDK calls `GET /v1/organizations/plugins/{plugin_id}/installation_settings` of the Claude Enterprise Plugins API and fetches further pages automatically. It returns an organization-owned plugin's settings by `created_at` descending: one per group that has a setting, plus the plugin's own organization-wide setting, which is absent while the marketplace default is inherited. The endpoint filters by `target_type` (`organization` or `rbac_group`) and requires `read:plugins`.

```python
import anthropic

client = anthropic.Anthropic()

settings = client.organization.plugins.installation_settings.list(
    "plugin_01Hq3vX8kZcN2mB7pR4tY9wL"
)

for setting in settings:
    print(f"{setting.plugin_id}: {setting.installation_preference}")
```